**`strict` in a Claude Code marketplace plugin entry**

`strict` is a boolean in a plugin entry of a Claude Code `marketplace.json`. It defaults to `true` and sets whether the plugin's manifest, `plugin.json`, is the definitive source for the plugin's components. It matters when the fetched plugin has its own `plugin.json` and the entry also declares component fields: `commands`, `agents`, `skills`, `hooks`, `outputStyles`, or `themes`. With no `plugin.json`, the entry is the manifest regardless of `strict`.

```json
"name": "my-plugin",
"strict": false
```